**Decision guide: MCP tunnel or direct connection?**

You have a Model Context Protocol (MCP) server and want Claude to use it. An MCP tunnel, a path from Claude to an MCP server inside your private network, is one way to get there. Work through these questions to see whether it is the right one.

**1. Is the server already reachable from the internet?**
If it is, skip the tunnel and connect directly. Three direct options exist:

- the Messages API MCP connector
- the Claude Managed Agents MCP connector
- a custom connector in claude.ai

**2. Is a public endpoint ruled out for this server?**
When the server can't be given one and Claude still needs it, use an MCP tunnel.

**3. Are you unable to let inbound traffic from Anthropic's IP addresses into your network?**
That restriction also points to an MCP tunnel.

**4. Where will the server be used?**
Tunnels work with two products, Claude Platform and Claude Enterprise. Pick the one in which the private server will be used. Claude Enterprise offers MCP tunnels as an available feature, while Claude Platform offers them in research preview.

| Situation | Choice |
|---|---|
| Server reachable from the internet | Direct connector |
| Server can't have a public endpoint | MCP tunnel |
| Inbound traffic from Anthropic's IP addresses can't be allowed | MCP tunnel |